**Where does the "plan before acting" instruction live?**

*Reading the inventory agent code from Anthropic, the user's question is one plain sentence. So what tells Claude to reflect between lookups?*

The instruction is in the `system` parameter of the Claude API request, not in the question. The Python agent defines it once:

```python
SYSTEM = (
    "After each tool result, reflect on what it shows and "
    "plan your next step before you act."
)
```

Its `send()` helper passes `system=SYSTEM` to `client.messages.create` on every request in the tool loop, together with `thinking={"type": "adaptive", "display": "summarized"}` and the model `claude-opus-5-6`. The prompt asks for reflection without guaranteeing a thinking block each time: `claude-opus-5-6` can still skip one when the next step is obvious.